Home directories on the university's research cluster have a tight quota, and Farah, a graduate student, keeps running into it. She wants the plugin files that Claude Code downloads to live on the roomier scratch disk, and she was about to rig up a symlink.

`CLAUDE_CODE_PLUGIN_CACHE_DIR` overrides Claude Code's plugins root directory, which defaults to `~/.claude/plugins`. The name is misleading: the variable sets the parent directory, not the cache itself. Marketplaces and the plugin cache live in subdirectories under the path she gives, so both end up on the scratch disk.

```json
{
  "env": {
    "CLAUDE_CODE_PLUGIN_CACHE_DIR": "/scratch/farah/claude-plugins"
  }
}
```

Farah writes an absolute path because Claude Code copies values from a settings file as written; no shell processes them, so `$HOME` would stay as typed.